A screenplay-feedback tool wants to link each reviewer note in its database to the message that opened the Claude session. The developer searches the object returned at creation for message identifiers, finds none, and suspects that the opening messages were dropped.

They were saved. In Claude Managed Agents, each event passed in `initial_events` is validated and persisted before the create response returns, in list order, with a server-assigned ID. The events are simply not echoed on that response. Listing the session's events retrieves them. In Python:

```python
session = client.beta.sessions.create(
    agent=AGENT_ID,
    environment_id=ENVIRONMENT_ID,
    initial_events=[
        {"type": "user.message", "content": [{"type": "text", "text": "Critique act two."}]},
    ],
)
events = client.beta.sessions.events.list(session.id)
```

Because persistence finishes before the create call returns, the list call can follow immediately, and the tool can match its messages to IDs by their order.